Evaluating a biotech company means judging a drug's science, its trial design, its patent position and its balance sheet, and each of these affects the others. An analyst who wants them assessed together can upload the SEC filings, the clinical trial protocol and the patent documents to Claude and use Claude Opus 5.5. That model reads all of them simultaneously, builds the financial modeling alongside the scientific assessment, and follows the dependencies that run between one document and the next. Its output is research, not financial advice.